Claude for Government, Anthropic's FedRAMP High authorized product for U.S. government agencies and organizations that support government work, has its own admin portal. The portal provides SSO (single sign-on), SCIM provisioning, seat tiers, spend caps and an audit log. Anthropic lists these controls separately from those of Claude Enterprise and the Team plan.